**Building a chat UI on the Claude API with thinking. A coworker says streaming only covers the final answer, so the screen stays blank until Claude finishes reasoning. True?**

No. A Claude API application that uses thinking, the feature in which Claude reasons before it answers, can stream thinking summaries too. The display happens in two stages: your interface first shows a summary of Claude's thinking as that summary arrives, and then it shows the answer. What the user reads in the first stage is a summary of the thinking, so label it that way in your UI. Anthropic's thinking examples include one called "Streaming thinking summaries" that demonstrates this sequence with a sample and its result.